"Is 95% good enough?" asks the operations lead at a catering company, where a Claude prompt drafts event quotes that go straight to clients. Nobody on the team knows where such a number should come from.

The number he's after is the accuracy floor, the share of eval cases a Claude model must get right before it ships. An eval is a set of inputs with expected answers, run on each candidate model. To set the floor, he works out what one wrong answer costs. The more it costs, the higher the floor should be.

A mistake that someone fixes with a few minutes of checking leaves room for some misses. If one wrong answer costs $1,000, perhaps because it reached a client, the floor goes to 100%, and what the model costs hardly matters.